An auction house uses the Claude API for two things: lot descriptions for next month's catalog, and a live assistant for bidders. Management wants lower spend with no drop in the writing.

Four levers cut cost without lowering output quality: prompt caching, token hygiene (trimming unneeded tokens), batch processing, and a prompt audit against the model currently in use. Two of them need care.

Batch processing gives 50% off in exchange for latency, and it suits work that can wait up to 24 hours. The catalog descriptions qualify, and the bidder assistant does not.

Context editing, one of the token-hygiene levers, did not pay off in Anthropic's measurements: it cost more than it saved on a short run and changed nothing on a long one. Those results are internal and directional, so the developer should measure context editing on the assistant before relying on it.